Two game studios share a build-automation server over a channel of their own design. Hiro, who wrote the first version, is tempted to swap the messages for a compact format he invented and to send the version information once per connection. The partner studio keeps asking how to connect at all.

His channel is a custom transport under the Model Context Protocol (MCP), revision 2026-07-28, and both shortcuts break its rules. Implementers of custom transports MUST preserve the JSON-RPC message format, the MCP message patterns, and the per-request metadata model, in which every request carries its protocol version and client capabilities in its body.

The partner's question has an answer too: custom transports SHOULD document their connection establishment, message framing, and cancellation patterns to aid interoperability. Hiro keeps JSON-RPC with per-request metadata and writes up those three topics.